Salesforce in Claude (beta) was announced on Anthropic's Claude for sales page. In it, Claude works from a seller's book of business using 37 pre-built skills, which cover everything from renewal prep to meeting follow-up. Anthropic says every action lands back in Salesforce under the seller's existing permissions. The offering was labeled beta in that announcement.